`anthropic-review-broker-*` is the name pattern for the Anthropic roles that may assume the review role on a customer-held Amazon S3 bucket in Claude Platform's Enterprise Frontier Safeguards (EFS). A matching role must also sit in AWS account `804820989669`, belong to Anthropic's AWS organization and have no path. Anthropic names each session's job in its source identity, which CloudTrail records, and three values are accepted. The CloudFormation trust policy includes these lines:

```yaml
sts:SourceIdentity: [anthropic-efs-review-cases, anthropic-efs-review-responses, anthropic-efs-review-removal]
```

```yaml
ArnLike: {"aws:PrincipalArn": "arn:aws:iam::804820989669:role/anthropic-review-broker-*"}
ArnNotLike: {"aws:PrincipalArn": "arn:aws:iam::804820989669:role/*/*"}
```